**Surely every span from the Claude add-in for Office says which user triggered it? Ours don't.**

That depends on how people sign in. In Claude for M365 (Claude for Excel, PowerPoint, Word, and Outlook), when users sign in with neither a Claude account nor a Claude for Government sign-in, the spans sent to your custom OpenTelemetry collector do not name the user.

You can still group a session's turns by the `session.id` attribute and identify the file by `document.url`. Putting a name to the session takes outside data: match `request_id` from a completed `agent.stream` (model call) span to the message `id` in your gateway's or cloud provider's logs, provided those logs record that `id` and identify each user.